**The Claude Opus 5.6 migration guide**

Anthropic's Claude Opus 5.6 migration guide lives at platform.claude.com/docs/en/models/opus-5-6/migration-guide. Its subject is what to change in your code when an application moves to Claude Opus 5.6. Prompt tuning is covered separately, in Prompting Claude Opus 5.6, which describes prompting patterns for applications that call the Claude API directly and links to the migration guide as further reading.